**Q: My impression is that the binder-gauntlet skill lets Claude phrase the caveats in the dossier however it likes, as long as some caveats appear. Is that so?**

No, the wording is largely fixed. The binder-gauntlet skill in the anthropics/life-sciences repository tells Claude to take the limits language from `references/honest-limits.md` and use it "verbatim or close to it" when it writes the validation dossier for designed binders. Light adaptation is allowed, but a free rewrite is not what the skill asks for. The limits language states what the computational checks can and cannot show. It covers the correlated nature of agreement between co-folding models, what controls demonstrate, what confidence filters do and do not predict, and how developability descriptors are presented.